**Q: As I remember it, Claude Code uploads an artifact file regardless and the server rejects bad encoding. Still true?**

That describes versions before v2.1.267. Back then, Claude Code uploaded an artifact's source file without checking it, even if the file wasn't valid UTF-8 text or contained the replacement character `U+FFFD`, and the server was what refused the publish.

From v2.1.267 on, Claude Code does the check itself and refuses before uploading anything. The Artifact tool result names the first line and column to fix and ends with `Nothing was published.` Usually Claude then rewrites the file and publishes again.